Separate conversations, same files: that is how the agents of a workflow run relate to each other in Claude Managed Agents (beta). In a run, the server executes a program the agent wrote, and every agent works in a session thread with a conversation history of its own. Two threads reading contracts at the same time nonetheless see one set of files, which also covers the files of any memory store the session mounts. The reason is that all of the run's threads work in the session's sandbox.